**Q: `claude mcp get` prints `${API_BASE_URL}` literally in my server's URL. I assumed it would show the real address, so is expansion broken?**

That display alone does not indicate a problem. For MCP servers in local, project, or user scope, Claude Code shows a `${VAR}` reference by its name instead of its resolved value. You will see this in `claude mcp get` output, in `claude mcp list` output, and in the URL or command line of a server's detail view under `/mcp`.

Servers that your organization provides through the `managedMcpServers` setting are displayed differently: those same places show only the host part of the URL.